**Q: Can anyone paste a real `str_replace` payload? I want a fixture for testing my text editor tool code without calling the Claude API each time.**

Here is one that repairs a Python `for` statement missing its colon. It is the `input` object of a `tool_use` block named `str_replace_based_edit_tool`, Claude's text editor tool:

```json
{
  "command": "str_replace",
  "path": "primes.py",
  "old_str": "for num in range(2, limit + 1)",
  "new_str": "for num in range(2, limit + 1):"
}
```

`old_str` holds the broken text as it currently stands in `primes.py`, and `new_str` is the same text with `:` appended. For the test, put that loop line in a sample file character for character, because `old_str` has to match exactly, including whitespace and indentation. After your handler runs, the line should end in a colon.